**Tracing a billing outage to its cause**

If every kind of billing as your app has stopped, one possible cause in Linked billing (beta on Claude Platform) is that an account was archived. If customers' OAuth tokens no longer bill, a possible cause is that the app was switched to a different account. Both outcomes apply after customers are linked, and both concern the same account, the app's operator service account.